Between signing up and launch there is a gap, and a product lead at a travel company wanted to know what happened to data retention during it. His team was interested in Enterprise Frontier Safeguards (EFS), the Anthropic offering that will pair the privacy of zero data retention with safeguards for detecting misuse. Anthropic covered the interim in its September 1, 2026 announcement: until EFS is ready, eligible customers get zero data retention on Claude Fable 5 and Claude Fable 5.1. He wrote down the three conditions attached to that statement. It applies to eligible customers, it names those two models, and it describes the period before EFS is ready. Anthropic said the first step was to request access with the form in the announcement.